**Q: Cross-origin call from a webpage to the Claude API: what header is required, and what's the catch?**

The request must include this header:

```
anthropic-dangerous-direct-browser-access: true
```

A request sent directly from a browser is a cross-origin (CORS) request, and the Claude API accepts one only when that header is present.

There are two catches. First, the header doesn't guarantee acceptance, because some organization and workspace settings block browser requests even when it's included. Second, the key sits in the page's code, where anyone who uses the page can read it. For a web app, the recommended route is a back end of your own that holds the credential and calls the Claude API.